An application might route most Claude traffic through a client that retries refusals with the beta client-side fallback middleware, while one code path sets its fallback on the request. That path needs a decision. One choice is to send its request from a client that has no middleware. The other is to keep the existing client and delete the request-level setting. The setting at issue is the `fallbacks` parameter, which the SDK won't accept alongside the middleware because the two do the same job.